**Q: MCP connection keeps failing. Which skill in the Automations.app MCP Connections plugin, and what does it look at?**

Use mcp-error-and-rate-limit-triage. The Claude marketplace listing for MCP Connections - Automations.app says this skill diagnoses failed MCP connections and approved reads. It works from sanitized HTTP/JSON-RPC evidence, and it also draws on the protocol version, scopes, timeout and quota. Bounded retry design is the last item in its description, meaning retries that have a limit. The word "sanitized" is part of the skill's stated approach to the HTTP/JSON-RPC evidence. Automations.app made the plugin, and troubleshooting is one of the areas that its 12 skills cover.